**Worked example: reviewing code that handles API values in anthropic-sdk-ruby**

Suppose a pull request to the Anthropic SDK for Ruby adds a hand-written helper that handles events. The helper uses Ruby's `case … in` pattern matching with one arm per known event, and it consults a hand-typed list of variant names that the SDK's generated code also carries. A reviewer following the repository's REVIEW.md would work through it like this.

*Step one: look at the end of the `case`.* The helper has no `else` and no catch-all arm. In that shape, a value that matches no arm raises `NoMatchingPatternError`. The repository's own rules in REVIEW.md name this pattern as Important whenever the matched value is an event, a content block or another API value. What the rule asks for is an arm that lets the value through.

*Step two: ask what happens with something new.* REVIEW.md also has a broader rule, which makes Important any code that fails on an enum member, union variant or field that this version of the SDK does not know. The helper raises on an unfamiliar event, so it breaks this rule as well.

*Step three: examine the list.* A hand-written list of fields, variants or names is reported as Important when three conditions hold together: generated code carries the same list, a missed member would cause a bug, and there is no tripwire test, meaning a test that fails when a member is missed. If the pull request includes such a test, or if an omission would cause no bug, the list does not meet this rule.